One shared history is enough for a conversation that several Claude models take part in. There is no need to build a copy for each model or to clean out the thinking blocks (earlier reasoning) that a previous model wrote, and doing either goes against the guidance. Going from `claude-fable-5-1` to `claude-opus-5-5`, for instance, means changing the model ID and resending everything. This is how a mid-conversation model switch works with preserved thinking on the Claude API.